**Changing a live tunnel while dispatchers are working**

A freight company lets its dispatchers look up shipments from Claude, using internal MCP servers reached through an MCP tunnel in Claude Enterprise. The operations engineer has edited a setting but keeps postponing the deployment, because lookups run all day and she expects a restart to drop them.

The procedure she needs is applying a change, which rolls edited values or config files out to the running tunnel stack with as few interrupted calls as possible. Instructions exist for Helm, Argo CD, `kubectl apply` and Docker Compose.

Shutdown behavior explains what happens to lookups in progress. A tunnel client that is stopping accepts no new requests, and it gives the calls already open up to 60 seconds to end. A shipment lookup that finishes within that window can complete while the client is stopping.